Rafael's company ships the same document-analysis assistant three ways: as a terminal command, as a website and as a desktop program. The slow tool behind it sends updates, and he wonders whether all three must display them identically.

They do not have to. With Model Context Protocol (MCP) logging and progress notifications, the server emits the messages and each client chooses a presentation that suits its application type. A CLI application simply prints messages and progress to the terminal. A web application pushes updates to the browser using WebSockets, server-sent events or polling. A desktop application updates progress bars and status displays in its UI. For Rafael, that means the callback functions in each client receive the notifications and route them to the display that the client has.